`url_not_allowed` is the failure that every `web_search` or `web_fetch` call produces when a roster agent's `allowed_domains` has nothing in common with the coordinator's allow-list in a Claude Managed Agents multiagent session (beta). A roster agent is one that the coordinator can delegate to. The tool is not removed in this case; it stays present, and each call fails. Keeping the roster agent's allow-list inside the coordinator's avoids the problem.